While building a thin HTTP wrapper for her university's research computing group, Hana has to decide which fields her "retire an agent" function must demand from callers and which it can leave blank. The agents run Claude on Amazon Bedrock.

The call she is wrapping is Archive Agent, a beta endpoint of Claude Managed Agents on Amazon Bedrock at `POST /anthropic/v1/agents/{agent_id}/archive`. It accepts two Anthropic headers, and both are marked optional:

- `anthropic-version` is a string.
- `anthropic-beta` is an array of `AnthropicBeta` values.

Hana models the first as an optional string and the second as an optional list. The agent's identifier travels in the path as `agent_id`, not in a header. Anthropic's example request fills in both headers, with `anthropic-version: 2026-10-21` and `anthropic-beta: managed-agents-2026-04-01`, which gives her concrete values to offer as her wrapper's starting settings.